**Built-in injection defenses of the browser use tool, and their ceiling**

The Claude API's browser use tool (`browser_toolset_20260801`) comes with two Anthropic-side protections against prompt injection, which is page text written to manipulate Claude. First, the model is trained to resist such text. Second, classifiers automatically scan what the browser returns, such as page text or screenshots. Neither layer is complete: on supported models such as `claude-opus-5-5` or `claude-sonnet-5-5`, Claude sometimes follows in-page instructions that conflict with yours. Isolation, domain allowlists, URL scheme checks, and human confirmation remain important precautions for your application to provide.